**Q: I'm writing a parser before I have live data. What shape comes back when I request a chat's messages from the Compliance API?**

The response of the Claude Compliance API's Get chat messages endpoint (`GET /v1/compliance/apps/chats/{claude_chat_id}/messages`) contains the chat's `id` and a `chat_messages` array. Fields on each message include:

- `id`: a unique identifier such as `claude_chat_msg_abcd1234`
- `artifacts`: versioned documents the assistant generated or updated, or null
- `files`: binary attachments the user uploaded, or null
- `created_at`: a date-time timestamp
- `content`: an array of content blocks

`content` is not a single string. Each block has a `type` of `text`, `tool_use` (a tool invocation requested by the assistant) or `tool_result` (what a tool invocation returned), so have your parser branch on `type`.